**Sorting customers into two repair lists**

When an archive has revoked customers' OAuth tokens in Linked billing (beta), it helps to split those customers in two. People who never gave the app a refresh token only repeat their original approval, without being unlinked first. People who did give one need to be linked again, and their old tokens must not be refreshed in the meantime. Neither list is worked until the app has somewhere for customer-token requests to run, so the developer first picks a new default workspace in the Claude Console.